**Is it correct that Impel got dealer business review prep down to about half an hour with Claude? And did support see anything similar?**

Correct. Anthropic's case study says account reps at Impel, an automotive AI company, used to hand-assemble every monthly dealer business review, spending 3 to 4 hours on each. Prep now takes about 30 minutes, with Claude drafting the briefs from Snowflake. The case study states this as 85% less prep time per dealer business review.

Support improved as well, though by a different measure: Impel handles 20% more support cases. The time reclaimed there goes to migrations and strategic projects.